A travel agency's assistant looks up fares on a web portal and records them in a desktop reservation program. During testing, a click in the desktop program failed, yet the page lookups later in the same turn still ran. The developer suspected a bug, expecting the failure to cancel everything after it.

This is how the tool runner behaves when the beta browser and computer toolsets of Anthropic's Python or TypeScript SDK share one request. The tool runner is the SDK helper that runs the agentic loop and dispatches Claude's calls. Once a call fails, it skips the remaining calls in that turn only if they belong to the same toolset as the failed one. A failed `computer` call therefore drops the turn's later `computer` calls, while the turn's `browser` calls go ahead.